A fitness coaching app's engineer set a limit of 100 in her Python script, expecting at most 100 of Anthropic's flagged cases, and the loop printed more than that.

This is how the Python SDK lists Safety Cases in the Safety Cases API, which is in beta within the Compliance API. Iterating over the result fetches further pages automatically, so `limit` is the page size and not the total.

```python
import os
import anthropic

client = anthropic.Anthropic(api_key=os.environ["ANTHROPIC_ADMIN_KEY"])

cases = client.beta.compliance.review.cases.list(
    updated_at_gte="2026-11-23T18:15:34Z",
    order_by="updated_at",
    order="asc",
    limit=100,
)

for case in cases:
    print(case.id, case.status.type, case.updated_at)
```

Here `ANTHROPIC_ADMIN_KEY` holds a Console Admin API key created while the API was available to the organization. On Claude Platform on AWS or Claude Models on Google Cloud (Anthropic managed), the platform's own credentials and base URL are used instead.